**Q: I have a pricing sheet and a handful of markdown docs my agents should read during a Claude Managed Agents run. How do I get them somewhere the agents can open them?**

It takes two steps per file in the Python SDK: upload it, then describe where to mount it. `client.beta.files.upload` returns a file object, and its ID goes into a resource entry along with a `mount_path`, the path at which agents find the file.

```python
import os

resources = []

def mount(path, content):
    f = client.beta.files.upload(
        file=(os.path.basename(path), content.encode(), "text/plain")
    )
    resources.append({"type": "file", "file_id": f.id, "mount_path": path})

mount("/mnt/user-data/pricing_rules.md", PRICING)
```

`PRICING` is a string holding the file's text. After mounting everything, pass `resources=resources` to `client.beta.sessions.create`. Managed Agents is in beta, and the session call takes `betas=["managed-agents-2026-04-01"]`.